**Localizing an agent's search results**

Search results can be localized for a Claude Managed Agents agent by describing roughly where the user is: a city name, a region or state name, a country, an IANA timezone such as "America/Los_Angeles", or any mix of these. The country has to match `^[A-Z]{2}$` as an ISO 3166-1 code, so lowercase "us" does not fit, and the other three strings run from 1 to 255 characters. All of it goes in the `user_location` object of the `web_search` config, alongside the required `"type": "approximate"`. Remember the beta header value `managed-agents-2026-04-01` on `POST /v1/agents`.

```json
"user_location": {"type": "approximate", "country": "US"}
```